Priya runs the build servers at a games studio and installs every tool on them by hand. One morning, developers whose laptops had just updated Claude Desktop couldn't open remote coding sessions on those servers.

The cause was a version mismatch. Claude Desktop v7.37095.0 (2026-11-24) bundled Claude Code 2.1.331 and changed what SSH hosts need for Code sessions:

- Claude Code version: `2.1.331`
- SSH helper version: `edb2ad3a106edb03d3c0ac4bde42f95ac690d975`

This concerned administrators who install Claude Code or the SSH helper on their SSH hosts themselves, or who serve them from their own mirror. They had to add both new versions before computers updated. Until they did, updated computers might not start or reach SSH sessions on those hosts. Priya's fix was to add Claude Code 2.1.331 and the new helper version to each server.